**Q: The commerce-agents shopping agent has a `load_skill` tool contract, but the Claude Code CLI has its own way of loading skills. How does the Agent SDK runtime reconcile the two?**

In `shopping_agent_sdk`, skills go through the CLI's `Skill` tool. The function `ensure_project_skills` links `../skills/*` into the package directory's `.claude/skills/`, which is gitignored, and the options allow the `Skill` tool for those skill names. On the prompt side, the static prompt from `shopping_agent.prompt` carries the same skill index, and it also carries `SKILL_TOOL_ADAPTER`, defined in `commerce_common/agent_sdk.py`. That adapter points the model at `Skill` instead of `load_skill`, a contract that this runtime does not register.